**What `BatchCreateRequest::builder()` assembles**

`BatchCreateRequest::builder()` produces one entry for a batch in Claude's Message Batches API when using the Anthropic Rust SDK. Two values go in. The `.custom_id(...)` call takes an identifier that the caller picks, for example "request-1". The `.params(...)` call takes the `BatchCreateRequestParams` (model, messages, token limit) for that request. Finishing with `.build()` yields the entry.

```rust
let id = "request-1";
let entry = BatchCreateRequest::builder().custom_id(id).params(params).build();
```